A redesigned Claude project, available in beta in Claude Code from September 17, 2026, begins with the user selecting a goal as well as the repo or context. Claude's first move is to suggest work that it can pick up right away. Five things about the project can be configured by the user: its cloud environment, connectors, plugins, instructions and model.